Hana develops a TypeScript web application for code review. She wants the kind of agent she knows from Claude Code to work inside her product, running on servers that her own team operates, with no one typing at a terminal.

Her case matches the Claude Agent SDK. It is the choice for embedding Claude Code's agent in your own Python or TypeScript application, in a process you operate. The Agent SDK is a library, and it works by running the Claude Code binary. It brings along Claude Code's capabilities, among them built-in tools, permissions (which tools run automatically and which need approval), sessions (context kept across exchanges), and hooks (custom code run at key points in the agent lifecycle). Hana's application is TypeScript and her team runs the process, so both conditions are met.